At a small game studio, Lena wants to fire off a quick objection to the decision against their level-design plugin, then follow up with a fuller argument next week once her teammates have gathered details.

That plan doesn't fit how appeals work in Anthropic's directory. A member who can edit the plugin can appeal each decision once, whether the decision is a refusal of one version or a rejection of the submission. Lena should collect the team's points first and send one statement through **Appeal this decision** on the plugin's page in the developer portal at claude.ai/directory/manage.

Time can also matter, because the plugin's page shows the deadline when there is one. She should check it before deciding how long to wait for teammates. If the page doesn't offer an appeal at all, the studio contacts Anthropic instead.